"How much should I pay in estimated taxes for Q2?" A fictional sole proprietor asks this question, and it is answered in four stages. First the year-to-date P&L (profit and loss report) comes out of QuickBooks. Next the owner is asked about prior estimated payments. Then the estimate is calculated, and finally a written summary is handed over. This sequence is the quarterly estimated tax example in the tax-season-organizer skill, which ships in Anthropic's Small Business plugin in the anthropics/knowledge-work-plugins repository on GitHub.